**Reading the output of a Message Batch**

I called `client.messages.batches.create()` in the Anthropic TypeScript SDK and figured the replies would be in the returned object, as with `messages.create()`. Where are they?

**Answer:** They come from a separate call. A Message Batch has been processed once its `.processing_status === 'ended'`. At that point, pass the batch's ID to `client.messages.batches.results()` and walk the entries with `for await`. Check each entry's result type before reading its message:

```typescript
// batch was returned by client.messages.batches.create()
const results = await client.messages.batches.results(batch.id);
for await (const entry of results) {
  if (entry.result.type === "succeeded") {
    console.log(entry.result.message.content);
  }
}
```

For entries whose `entry.result.type` is `"succeeded"`, the reply's content is at `entry.result.message.content`.